**One of our analysts tidied up her scheduled tasks, and now the past runs are missing from my export. Connected?**

Yes. Deleting a scheduled task also deletes the sessions that its runs started, so the Compliance API (Claude Enterprise) has nothing left to return for them. Projects in the new projects experience cascade in a similar way, from two directions:

- When a user deletes the project, the sessions of its conversation and threads are deleted with it.
- When you delete such a project through the Compliance API, its remote sessions are deleted too.

A deleted remote session drops out of the remote session endpoints, and its transcript is not recoverable through the Compliance API. A user can delete a task at any time, so export the transcripts you must keep on a regular schedule.